Working with legal documents in Claude, such as reviewing a set of contracts or exporting a draft, is reflected in several tool names. `attach_document`, `get_file_status`, `show_documents` and `list_collections` appear alongside `read_review_table`, `list_output_documents`, `get_output_document` and `export_document`. These eight tools ship with the Clio plugin, the Claude marketplace integration with Clio's legal AI agent Vincent.